Marta, an engineering manager at a logistics firm, hears two worries from her team. Some ask what will be left for them to do if software writes the code. Others suspect the whole idea is still a lab experiment.

Anthropic's article on the key benefits of agentic coding, meaning AI agents such as Claude Code that execute whole development tasks autonomously, speaks to both. On the first worry, it describes a division of labor across the development workflow: agents handle the implementation details, while developers focus on architecture, user experience and business logic. On the second, the article states that the technology has matured from an experimental concept to production-ready systems that developers can rely on daily. Marta can present both points to her team as Anthropic's own claims.